**Managed Agents, Python: agent produced a report. How do I find it?**

Files that a Claude Managed Agents agent writes to `/mnt/session/outputs/` during a session can be listed through the beta files API. Scope the list to the session by passing its ID as `scope_id`, and include the Managed Agents beta string in `betas`:

```python
files = client.beta.files.list(
    scope_id=session.id,
    betas=["managed-agents-2026-04-01"],
)
for f in files.data:
    print(f.id, f.filename, f.downloadable)
```

`client` is an `anthropic.Anthropic()` instance and `session` is the session in which the agent ran. The entries are in `files.data`. The directory to remember is `/mnt/session/outputs/`, so if you want to collect a report afterward, have the agent save it there. Each entry's `id` is what you pass to `client.beta.files.download`.